On her first week with a finance operations team, a DevOps contractor is told to get the ledger-matching agent running. She has an API key and addresses for two data services, and she needs to know what to set and what to run.

The GL Reconciler managed-agent template in Anthropic's anthropics/financial-services repository needs three environment variables. `ANTHROPIC_API_KEY` holds the key, `GL_MCP_URL` points to a read-only general ledger MCP connector, and `SUBLEDGER_MCP_URL` points to a read-only subledger MCP connector. From `managed-agent-cookbooks/gl-reconciler` she runs:

```bash
export ANTHROPIC_API_KEY=sk-ant-...
export GL_MCP_URL=...           # read-only GL MCP
export SUBLEDGER_MCP_URL=...    # read-only subledger MCP
../../scripts/deploy-managed-agent.sh gl-reconciler
```

The script path is relative, so the working directory matters. The deploy script uploads skills, creates the leaf workers, and calls `POST /v1/agents` with the resolved config.